Every week, the accounting manager of an event-staffing agency repeats the same routine by hand. She cannot write code, yet she wants to hand the routine off and still see what was done. Aura Flow, a feature of Rillet, is meant for this kind of recurring accounting work. Rillet is an agentic ERP (enterprise resource planning system) powered by Claude and listed on Claude Marketplace. Delegation begins with the user describing the accounting process in plain English. Aura Flow then executes that process on schedule, with every step logged. In her case, she would write out the routine in ordinary words and let Aura Flow run it when it is due. The log of steps gives her a record of what happened in each run.